Credentials that Anthropic holds and adds to an agent's outbound requests in Claude Managed Agents (beta) are kept in a store called a vault. It covers MCP credentials as well as environment-variable secrets, and neither is placed in the sandbox. Before carrying the name vault, this feature was known internally as TATs, an abbreviation of Tool/Tenant Access Tokens, so the older term refers to the same thing.